**Q: What's the actual deadline for `sessionRetentionHold`, and what if I miss it?**

The deadline is 12 pm PT on December 17, 2026. It applies to admins of Claude Desktop on a third-party cloud who use Suspend session deletion, which is the name of the `sessionRetentionHold` setting. An admin who does not act before that time loses the idle sessions the setting kept: Anthropic's changelog entry of November 3, 2026 says they are "deleted for good." Acting in time means setting `chatSessionRetentionDays`, `coworkSessionRetentionDays`, and `codeSessionRetentionDays` to 3,650 days, and then removing `sessionRetentionHold` once devices have the new periods.